Reaching a spend limit on a Claude Enterprise plan stops usage, so a warning while spending is still nearing the cap gives the organization notice before that happens. Such alerts go out when a user or the entire organization approaches a spending threshold that has been configured. The feature that sends them is called spend limit notifications.